**Claude Haiku 4.5 and the other dated Bedrock IDs**

Claude Haiku 4.5 has the base model ID `anthropic.claude-haiku-4-5-20251001-v1:0` on Amazon Bedrock, with an eight-digit date and a `-v1:0` ending. Three more Claude models share the format, and all three are deprecated:

| Model | Base model ID |
| :-- | :-- |
| Claude Opus 4.5 | `anthropic.claude-opus-4-5-20251101-v1:0` |
| Claude Opus 4.1 | `anthropic.claude-opus-4-1-20250805-v1:0` |
| Claude Sonnet 4.5 | `anthropic.claude-sonnet-4-5-20250929-v1:0` |

The date and suffix stay in place when a routing prefix such as `us.` is added.